**If my summary is going to a company-wide list, I assume the commercial-legal plugin just puts a privileged header on top and we're covered. Right?**

No. The stakeholder-summary skill in Anthropic's claude-for-legal repository specifically rules that out: Claude is told not to silently apply a privileged header and then help paste the text somewhere the header won't protect it. The skill treats company-wide lists as a destination that waives the protection. When a destination looks outside the privilege circle, the group of recipients within which protection holds, Claude is supposed to flag it and offer three options: (a) the privileged version for legal only, (b) a sanitized version for the broader channel, or (c) both.